Batch gates in the Claude Code Migration Kit's translation step come with a required report. The translation kickoff prompt tells Claude to give the burndown at each one, plus an estimated duration for the next step. That next step is the survey build, or Steps 5–6 if Step 4 has dissolved into the translation loop. The estimate is stated in both wall-clock minutes and active-attention minutes, and it is based on the batch timings Claude has just measured.